**We're drawing up next quarter's roadmap. Is there a newer replacement for the Claude Enterprise spend reports, and are the old ones still safe to call?**

Yes on both counts. The newer option is the Usage and Cost Analytics API, currently in beta, which has two endpoints: `GET /v1/organizations/analytics/usage` for token and request counts and `GET /v1/organizations/analytics/cost` for cost in USD. Those two are the alternative to four Claude Enterprise Analytics API reports under `/v1/organizations/analytics/`:

- `usage_report`
- `cost_report`
- `user_usage_report`
- `user_cost_report`

All four are now considered legacy, and they remain supported, so an integration that calls them keeps working. Schedule the move when you need something the newer endpoints offer, such as every group in every time bucket, or grouping by `actor` alongside other dimensions.